Nine tools make up one real estate plugin in the Claude marketplace, and their names fall into three groups. Three begin with `zillow_`: `zillow_property_search`, `zillow_property_details_by_address_or_name` and `zillow_city_neighborhood_real_estate_information`. Four mention Zestimates, Zillow's estimates: `get_zestimate`, `get_rent_zestimate`, `get_zestimate_history` and `get_zestimate_info`. The remaining pair are named for affordability and mortgage payments: `calculateHomeAffordability` and `interestRateMortgagePaymentSimulator`. Together they form the tool list of the Zillow plugin for Claude.